For fixed income reference data, cashflows, scenarios and risk analytics, the LSEG Financial Analytics Plugin can turn to the YieldBook domain. Historical pricing summaries fall under Time Series, while analyst estimates, company fundamentals, equity prices and macro data sit in Quantitative Analytics. The three domains belong to the LFA MCP Server, the plugin's connection to LSEG financial data and analytics.